Every September a university lab takes on new research assistants, and Hana, who runs its Rust tooling, wants a script that asks each newcomer to join the lab's Anthropic organization and can withdraw a request made in error.

Organization invites in the Anthropic Rust SDK cover this, through `client.organization().invites()`. Her script calls `create(InviteCreateParams)`, which sends `POST /v1/organizations/invites`, and checks a single invite with `retrieve(InviteRetrieveParams)`, which sends `GET /v1/organizations/invites/{invite_id}`. Awaiting either returns an `OrganizationInvite`. For an overview, `list(InviteListParams)` sends `GET /v1/organizations/invites` and returns `Page<OrganizationInvite>`. For the mistaken one, `delete(InviteDeleteParams)` sends `DELETE /v1/organizations/invites/{invite_id}` and returns `InviteDeleteResponse`.

Hana should not look for a way to edit an invite in place, because `invites()` has no `update` method. Its four methods are `create`, `retrieve`, `list` and `delete`.